**Calls from Claude's code need a final result**

Tool calls that come from Claude's code under programmatic tool calling can't be async in the Claude Messages API. Reply to them with a final result, not a running result that reports the call as still in progress. The message with that reply may also include a late result belonging to a different, earlier async call. You can recognize these calls by a `tool_use` block whose `caller` field names code execution.